A sell-side associate is about to contact prospective buyers for a client and needs a single page that describes the company without revealing which company it is. She works in Claude with the Investment Banking plugin from Anthropic's GitHub repository anthropics/financial-services, and she wants the shortest route to a first draft.

The plugin has a command for this job, `/teaser [company]`. It drafts an anonymous one-page company teaser, also called a blind teaser because the company is not identified in it. The command takes a company name as its argument, and its definition carries the argument hint "[company name]":

```
---
description: Draft an anonymous one-page teaser
argument-hint: "[company name]"
---
```

To get her draft, the associate types `/teaser` followed by her client's name.